**Practice problems: edited conversations and Claude thinking blocks**

Background: Claude's preserved-thinking check binds each thinking block to the conversation that produced it.

**Problem 1.** Midway through a Claude API session on Claude Mythos 5.1, an app registers one more tool and leaves all messages untouched. Are the earlier thinking blocks safe to send back?

*Answer.* No. The tool list is covered by the binding, as are the system prompt and earlier messages. Claude Mythos 5.1 enforces the check for every account on the Claude API, Vertex and Foundry.

**Problem 2.** The same app runs on Claude Fable 5.1 or Claude Opus 5.5. Is the 400 guaranteed?

*Answer.* Only with `prefix_mismatch_behavior` set to `"error"`. Left unset, the 400 is possible but not certain. The same holds for Claude Mythos 5.1 outside the three platforms above.

**Problem 3.** Thinking blocks sit in `messages.1`, `messages.3` and `messages.5`, roles alternate, and no message has `role: "system"`. The error starts:

```
messages.3.content.0: Invalid `signature` in `thinking` block. The block is bound to a different conversation.
```

What must be removed before the single retry?

*Answer.* The prefix identifies the block in `messages.3`. Remove it and the later one in `messages.5`.

**Problem 4.** Repeat Problem 3 with two user messages in a row in the history.

*Answer.* All three blocks go. A `role: "system"` message would have the same effect.

**Problem 5.** What else does the error text tell the developer?

*Answer.* It offers two remedies: remove the block, or set `thinking.block_binding.prefix_mismatch_behavior` to "drop_block". It names the required beta header (`thinking-binding-controls-2026-08-01`) if the request omitted it, and it may name the first changed message.